**When does it make sense to put `anthropic/requiresUserInteraction` on an MCP tool, and will it make my whole server prompt constantly?**

Use it when the permission prompt is the actual purpose of the step. A consent step or an access grant is the typical case: if Claude Code auto-approved the call, no human would ever have agreed to it. Setting `_meta["anthropic/requiresUserInteraction"]` to `true` in that tool's `tools/list` entry makes Claude Code show its prompt on every call Claude makes, or deny the call in `dontAsk` mode or a `-p` run with nothing to answer it.

The effect is per tool. If you flag a `grant_access` tool, the remaining tools from the same MCP server keep their normal permission behavior in Claude Code.